**Can I script the things I do in the Claude Console, like inviting people and managing workspaces?**

*I'm onboarding a dozen engineers a month and clicking through the Console is getting old. Does Anthropic have an API for that?*

Yes, the Anthropic Admin API. It lives under `https://api.anthropic.com/v1/organizations/*` and manages the organization itself. It does not send messages to Claude. It covers members and roles, invites, workspaces and workspace members, API keys, rate limit reports, usage and cost reports, service accounts, workload identity federation (WIF) and customer-managed encryption keys (CMEK). Your onboarding case falls under invites, roles and workspace members.

One thing sounds related but sits elsewhere: user profiles for your end customers are a separate API, not part of the Admin API.